**Decision guide: how narrowly to authorize agents from Claude Managed Agents**

If you run an MCP server and accept workload authorization grants (short-lived JWTs identifying an agent and its organization; beta, available by request), a valid signature does not settle what the agent may do. These questions shape the authorization rules.

**Can a customer have several accounts?** If so, give each account an identifier, for example `acme-prod`, that the customer sets as `aud_tenant`. Adopting it brings three duties: turn away grants that omit it, verify that the named account is owned by the customer that `iss` identifies, and issue the token for that account.

**Should all of a customer's agents get access?** A server that looks only at the issuer can let in every agent in that organization. Let the customer choose between one policy for all agents and tighter rules, and enforce the tighter rules with the `workspace` or `agent_id` claim.

**How should rules refer to one agent?** Use `iss` together with `sub`. The `nickname` claim is not to be used for authorization.

**Which servers and scopes apply?** Tell each customer at onboarding which scopes to request. At token time, make sure the `resource` parameter names an MCP server the customer may use, and that the caller is permitted the scopes in the `scope` parameter. Have a default scope ready, because a request can arrive with no `scope`, and the caller must then be allowed that default.